A language-learning startup runs different Claude models for its grammar checker, its conversation partner and its essay grader. The developers maintain a hand-written retry for declined requests and want to know which services can drop it.

Server-side fallback replaces that retry: the API runs a refused request again on another model and returns one response. It is in beta on the Messages API, on the Claude API and on Claude Models on Google Cloud (Anthropic managed), for ten models:

- Claude Fable 5.2, Claude Fable 5.1 and Claude Fable 5
- Claude Mythos 5.2 and Claude Mythos 5.1
- Claude Opus 5.6, Claude Opus 5.5 and Claude Opus 5
- Claude Sonnet 5.6 and Claude Sonnet 5.5

A service on one of these can send `fallbacks` with the `server-side-fallback-2026-07-01` beta. For a model or platform outside the list, client-side fallback, in which the SDK retries, is the option that fits.